A product manager at Samira's company files issues in the web repository but can't push code. Each time he asks Claude for help in a comment, the workflow fails, while the same request from a developer works. Samira has been reposting his requests under her own account.

The cause is the write access check in the Claude Code GitHub Action. On issue and pull request events, the triggering user must have write access to the repository, and the run fails before Claude starts when that user doesn't.

To let specific people through without write access, Samira sets the `allowed_non_write_users` input on the Action's step and also passes her own `github_token` input. Both inputs are needed.

Events that no user authors, such as a `schedule` trigger, skip this check. They still go through the Action's separate check that rejects bots not listed in `allowed_bots`.